**Decision guide: supporting MCP Roots, Sampling or Logging after SEP-2577**

SEP-2577, a Model Context Protocol (MCP) proposal created on 2026-04-14 and now Final, deprecates three features: Roots (guidance on which directories or files a server should use), Sampling (servers requesting LLM completions from the client) and Logging (structured log messages from server to client). The capabilities affected are `ClientCapabilities.roots`, `ClientCapabilities.sampling`, its task-augmented counterpart `ClientCapabilities.tasks.requests.sampling`, and `ServerCapabilities.logging`. The right course during the deprecation period depends on where your implementation stands.

**You are writing a new client or server.** New implementations SHOULD NOT add support for these features. The exception is backward compatibility with existing counterparts, such as a new client that has to work with a server already relying on sampling.

**You already support one of the features.** Keep advertising it. Negotiation is unchanged, and implementations that support a deprecated feature SHOULD continue to declare its capability.

**The other side declares a deprecated capability.** Your implementation MUST still handle it correctly. It SHOULD also emit a warning when such a capability is negotiated, for example in logs or developer tooling.

**You plan to use sampling only for tool use or model selection.** Those parts are deprecated along with the rest of Sampling. The list covers `ToolChoice`, which controls model tool selection during sampling, the `ToolUseContent` and `ToolResultContent` content blocks, `ModelPreferences`, which carries the server's preferences for model selection, and `ModelHint`, which gives hints for that selection. A server that needs an LLM can integrate directly with an LLM provider's API, which gives it full control over model selection, parameters and streaming.

SEP-2577 is kept as a historical record, so check the current MCP specification for authoritative requirements.